Late in a release week, Elena notices that her team's automated pull request reviews are being rejected. Her organization is on a Team plan, and the reviews have reached the subscription usage limit.

The reviews are Claude Code cloud scheduled tasks, a research preview feature that draws down subscription usage the same way interactive sessions do. When a task hits the subscription usage limit and usage credits are off, additional runs are rejected until the usage window resets. Organizations with usage credits turned on can keep running scheduled tasks on metered overage.

Usage credits are turned on at claude.ai/settings/usage. On Team and Enterprise plans, an admin turns them on for the organization at claude.ai/admin-settings/usage, so Elena asks her admin. Credits don't extend the separate hourly limits on starting runs, because none of those limits has overage.